**Metrics hygiene: model versus rig**

Metrics hygiene separates the model under test from the rig, meaning the eval machinery around it. For each performance metric (tokens, cost, latency) in an eval of a Claude application, it asks which of the two the number really reflects, and accepts only figures that describe the model. The reason for the care is that pass rate alone rarely answers what users want to know, which is usually what quality they can get for what cost and latency.